A developer reading slide-generation code sees numbers like `x: 0.3` and `y: 0.2` and cannot tell whether they are pixels, points or percentages. He is adjusting a company profile made with the fsi-strip-profile skill, which belongs to the investment-banking plugin in Anthropic's anthropics/financial-services repository and builds slides with PptxGenJS.

The numbers are inches. On the 4:3 slide that the skill uses, 10 inches wide and 7.5 inches tall, x measures horizontal position from the left edge, running from 0 at the left to 10 at the right. The y value measures vertical position from the top edge, from 0 at the top to 7.5 at the bottom. The skill tells Claude that content must stay within bounds and to leave a 0.3-inch margin on all sides. An element at `x: 0.3` therefore begins exactly at the left margin.